# How to attach a file in Claude

Claude accepts documents and images through its chat box. The steps differ slightly between the standard chat interface and the mobile apps.

## With the "+" menu

1. Click the "+" button, which sits in the lower left corner of the chat box.
2. In the menu, select "Add files or photos."
3. Pick the files that you want from your device.
4. Click "Open" to attach them.

## Without the menu

Two shortcuts skip the file picker. You can drag files and drop them directly into the chat window. For an image, you can also copy it and paste it into Claude from your clipboard.

## On a phone

In Claude for Android, tap "+" and then choose "Camera," "Photos," or "Files."

Claude for iOS has the same three choices behind "+": "Camera," "Photos," and "Files." Some versions of the iOS app label the third choice "Add files," so look for that wording if "Files" doesn't appear.

## Where the file goes

An upload has two possible destinations. One is an individual chat, where the file is attached for that conversation. The other is the Files section of a project, where the file stays as a persistent reference across conversations. A receipt that you have one question about fits a chat. A style guide that you consult in many conversations fits a project's Files section.